**Entity records in `compliance-tracker.yaml`**

An entity record is one item in the `entities` list of `compliance-tracker.yaml`, the tracker kept by the entity-compliance skill in Anthropic's claude-for-legal corporate-legal plugin. It describes one legal entity: its name, legal type, where and when it was formed, whether it is active, dormant or dissolving, and its registered agent. A nested `jurisdictions` list follows.

```yaml
entities:
  - name: "[Entity Name]"
    type: "[Corporation / LLC / LP / other]"
    state_of_formation: "[state]"
    formation_date: "[date or null]"
    status: "[active / dormant / dissolving]"
    registered_agent: "[CT Corp / National / in-house / other]"
    notes: ""

    jurisdictions:
      - state: "[state]"
```